A developer testing a recipe-writing agent notices that transcripts from last month's trial runs are still there. They had assumed each conversation would disappear once the agent finished. This is how Claude Managed Agents (beta) is designed: sessions are stateful resources, and their transcripts persist until you delete them. To clear out the old trial runs, the developer has to delete them.

The feature's zero data retention (ZDR) status goes along with this. Claude Managed Agents is not eligible for ZDR, with one exception: self-hosted Managed Agents under Legacy ZDR. That exception names self-hosted Managed Agents, where you run the whole service. Moving only the sandbox, the workspace where tools run, onto your own machines does not change how long Managed Agents keeps conversation history.